**Why earlier tuning results need repeating**

Suppose testing on Claude Fable 5 showed that `high` was the right level for a workload. That finding does not settle the choice for Claude Fable 5.1, since an identical label can mean a different quantity of thinking on a different model. The remedy is to evaluate `low`, `medium`, `high`, `xhigh` and `max` afresh on the newer model. In short, repeat the effort sweep when moving to Claude Fable 5.1.